Sending `self-hosted-2026-12-01` is necessary for one request in the setup of workload authorization grants (beta) on self-hosted Claude Managed Agents: the one that adds a `wag` credential to a vault. There the header looks like this:

```
anthropic-beta: managed-agents-2026-04-01,self-hosted-2026-12-01
```

Release 0.17 and earlier releases, which have no grants, refuse this beta on two kinds of requests, those for environments and those for skills. After a rollback to such a release, API clients must stop sending it.